Anthropic's Claude Managed Agents service applies three requirements, all mandatory, to sessions in a workspace with Anthropic Human Review (Anthropic's review of automated safety findings) off. The organization uses Claude Platform directly, not through a cloud provider. The workspace uses Enterprise Frontier Safeguards for the organization itself, not to offer it to customers. No user profile is attached to the workspace. A workspace with Anthropic Human Review on avoids these limits.